So that each drafted privacy impact assessment (PIA) follows a team's own habits, the privacy-legal plugin from Anthropic's claude-for-legal repository collects three answers during onboarding. One concerns the trigger: does every new feature need a PIA, or only certain categories? Another concerns length, put as "two pages or twenty". The last asks whether the user approves PIAs alone or a review committee does. These questions sit in Part 3 of the cold-start interview, and `/pia-generation` adopts the resulting trigger, format, depth and sign-off as its default template.